**Answering a Claude Code dialog from the keyboard**

A permission or confirmation dialog in Claude Code can be answered with a few default keys. Press Up or Down to change the option, Space to toggle a selection, Enter to confirm, and Escape to decline. In the keybindings file, `~/.claude/keybindings.json`, these keys correspond to `confirm:previous`, `confirm:next`, `confirm:toggle`, `confirm:yes` and `confirm:no` respectively. All five actions belong to the context named `Confirmation`.